The Adspirer Social Ads plugin for Claude, which works with Meta and TikTok advertising, includes six skills. They are `adspirer-paid-social`, `adspirer-social-ad-creative`, `adspirer-social-ads-optimization`, `adspirer-social-ads-performance`, `adspirer-social-ads-tools` and `adspirer-social-campaign-launch`. In that order they deal with planning and coordination, ad creative, wasted spend and pacing, read-only performance analysis, tool discovery and calls, and new campaign builds.